Scores for two football matches come back from a sports app's data provider at different speeds. The developer forwards each one to Claude as soon as it lands, in its own message, and hopes the order makes clear which is which.

Parallel tool use on the Claude API calls for a different reply. When a response holds several `tool_use` blocks, return one `tool_result` for each, all together in the next user message. This holds whether the calls ran concurrently, sequentially or in a mix. Pairing is done with `tool_use_id`, set to the `id` of the `tool_use` block being answered:

```json
{
  "role": "user",
  "content": [
    {"type": "tool_result", "tool_use_id": "toolu_01", "content": "Rovers 2, United 1"},
    {"type": "tool_result", "tool_use_id": "toolu_02", "content": "City 0, Athletic 0"}
  ]
}
```

Any text in that message goes after the `tool_result` blocks.